**Google Cloud, Anthropic managed: not the Vertex class**

It is easy to reach for `Anthropic\Vertex\Client` whenever Google Cloud is involved, but that class belongs to the Google managed offering. A PHP application on Claude Models on Google Cloud (Anthropic managed) has its own setup in the Anthropic PHP SDK. It depends on `google/auth` as a soft dependency, and it names its workspace through `workspaceId` or the `ANTHROPIC_GOOGLE_CLOUD_WORKSPACE_ID` environment variable. The class, currently in beta, is `Anthropic\GoogleCloud\Client`.

```php
use Anthropic\GoogleCloud\Client;

$google = new Client(workspaceId: $myWorkspace);
```